**What is the huge download when someone starts their first conversation?**

*Our network team noticed laptops pulling over a gigabyte from a Claude domain right after people sent a first message. Is that expected, and what happens behind our proxy?*

It is expected. With Unified Claude on in Claude Desktop on third-party platforms (3P), a device that can run Claude's virtual machine needs the VM workspace bundle. Unified Claude is the single **Claude** tab for chats and tasks, on by default in current versions. A device that doesn't have the bundle downloads it, at more than 1 GB, from `downloads.claude.ai` when the user starts their first new conversation. If a proxy or firewall limits downloads on your network, it needs changes to allow this download.